`BetaOrganizationInvite` is the object that the Claude API's beta Create Invite endpoint (`POST /v1/organizations/invites`) returns. It has ten fields: `type`, which is always `"invite"`; `id`; `email`; `role`; `status`; `invited_at`; `expires_at`; `accepted_at`; `created_by`; and `rbac_group_ids`. An abbreviated example shows some of them:

```json
{
  "id": "invite_015gWxCN9Hfg2QhZwTK7Mdeu",
  "email": "user@example.com",
  "status": "pending",
  "type": "invite"
}
```